**Q: Looking through the Ruby SDK for separate methods to post a message, approve a tool and return tool output in Claude Managed Agents. Can't find three. What am I missing?**

A: There is a single method for all of them: `client.beta.sessions.events.send_`. Note the trailing underscore, which keeps it from shadowing Ruby's `Kernel#send`. It takes the session ID plus an `events:` array of hashes, and each hash's `type` decides what you are sending:

- `"user.message"` for user input
- `"user.tool_confirmation"` for allowing or denying a paused tool call
- `"user.custom_tool_result"` for the output of a tool your code ran

```ruby
client.beta.sessions.events.send_(
  session.id,
  events: [{
    type: "user.message",
    content: [{type: "text", text: "Summarize the repo README"}]
  }]
)
```

If you plan to stream the response, open the stream before sending the message, because earlier events aren't delivered on it.